**Browser logs stay out of Claude's reach by default**

Console lines and network requests are content that the page controls, and passing them along widens what a page can put in front of Claude. There is a practical obstacle too: some automation stacks have no way to produce these logs. With `browser_toolset_20260801`, the Claude API's browser use tool, log access is consequently something an application adds on purpose. It sets `enabled` to `true` in the entry's `configs` object, provided its executor supports the member and the job requires it. The members in question are `read_console` and `read_network`.